# Decision guide: which v18.19841.1 features can you use?

Availability of the features in Claude Desktop v18.19841.1 (2026-12-01) depended on platform, plan and type of deployment. Find your goal, then check its conditions.

## You want an artifact to run in its own window

The release added installing an artifact as an app with its own window and icon, as a beta.

- It was added for macOS and Windows.
- On an Enterprise plan, an owner must turn it on first.
- An IT admin can turn it off on a computer through settings in the policy templates.
- It isn't available in third-party deployments.

## You want to change Claude Code's `settings.json` from the app

Editing the `settings.json` on this computer was added to Settings, under Claude Code. Any one of three conditions rules it out: a third-party deployment, `allowedWorkspaceFolders` being set, or a HIPAA restriction applying.

## You want to use a Cowork artifact from the keyboard

Live artifacts gained keyboard access. Designs and slide decks gained it in third-party deployments. For each of them, Tab to the artifact and press Enter to go in. F6 or Esc brings you back out.

## You want to see a file rendered in a Cowork task

In tasks on your computer, some HTML, SVG and React files began showing as code. Choosing Show preview displays the preview.

## If you are in a third-party deployment

You can't install artifacts as apps or edit `settings.json` in Settings, but you did gain keyboard access to designs and slide decks.